**I set a `conversation_id` in the Claude SDK, but `gen_ai.conversation.id` on my Managed Agents turn spans holds a different value. Shouldn't they match?**

No, they are two separate identifiers. The `conversation_id` you set tags SDK spans only. On the Claude API's turn, model-request and tool spans for Managed Agents, `gen_ai.conversation.id` is the thread ID. A thread is one agent's conversation inside a session: a single-agent session has one thread, and a multi-agent session has one per subagent.

The thread ID is useful in its own right. Group API spans by `gen_ai.conversation.id` and sort them by start time, and you can read one thread in order as a transcript. OpenTelemetry tracing for both the SDK and the API is in beta, so attributes can change.